Nine numeric codes explain a departure from a meeting in the Zoom Meeting SDK for Web Client View. Self-leave cases are 2 (SELF_LEAVE_FROM_IN_MEETING), 3 (SELF_LEAVE_FROM_WAITING_ROOM) and 4 (SELF_LEAVE_FROM_WAITING_FOR_HOST_START). Kick-outs are 6 (KICK_OUT_FROM_MEETING) and 7 (KICK_OUT_FROM_WAITING_ROOM). The rest are 1 (HOST_ENDED_MEETING), 5 (MEETING_TRANSFER), 8 (LEAVE_FROM_DISCLAIMER) and 0 (OTHER). The number arrives as `data.reasonCode` in the `onUserLeave` event.

```javascript
ZoomMtg.inMeetingServiceListener('onUserLeave', (data) => {
  console.log(data.reasonCode);
});
```